**We're moving a service from the Claude API to Amazon Bedrock. It uses `claude-sonnet-5` at the moment. What is the same model called over there?**

On Amazon Bedrock its base model ID is `anthropic.claude-sonnet-5`. For Claude models of the 4.6 generation and later, Bedrock puts `anthropic.` in front of the dateless name:

```text
anthropic.claude-{name}-{major}[-{minor}]
```

Other examples are `anthropic.claude-sonnet-4-6`, `anthropic.claude-opus-4-7`, `anthropic.claude-opus-4-8` and `anthropic.claude-opus-5`. The minor segment is optional, as the two version 5 IDs show.

Two details can trip up a migration. Claude Opus 4.6 carries an extra suffix, `anthropic.claude-opus-4-6-v1`. And on the `bedrock-runtime` endpoint you pass an inference profile ID, meaning the base ID with a prefix such as `global.` or `us.` added.